**Finding per-step tokens or an overall cost in the Claude Agent SDK**

A developer who wants to see how many tokens each request/response cycle consumed looks at the assistant messages that a Claude Agent SDK `query()` call emits. Someone who wants the estimated overall spend, or a split of cost by model, reads the result message instead, where the cumulative estimate is `total_cost_usd`. Choosing TypeScript or Python does not change how much detail is available, because both SDKs share one cost model; only the names of the fields and the nesting of per-step usage vary. The dollar values are estimates computed on the client, not billing records.